**A public ticketing server and a warehouse one behind the firewall**

A concert promoter wants Claude to use two sets of tools. One is a ticketing vendor's remote MCP server, a server that exposes tools for a model to call. The other is an MCP server for equipment inventory inside the promoter's private network. The lone developer would like to avoid both writing client code and opening ports.

Claude Platform has a feature for each. The MCP connector connects Claude to remote MCP servers so that it can call their tools, and you do not run an MCP client of your own. That covers the ticketing vendor.

MCP tunnels connect Claude to MCP servers inside your private network. The connection is outbound-only, so no inbound ports are open. That covers the inventory server, which can stay where it is.